Claude Code can't always tell in advance that a deployment will reject its requests on the server side, and on one platform it learns of the rejection only from the API. For that reason Claude begins with tool search, the default path, instead of waiting through `WaitForMcpServers`. After Claude Code moves the deployment to upfront loading, a Model Context Protocol (MCP) server that completes its connection has its tools available the next time Claude makes a request. This sequence applies to Microsoft Foundry deployments hosted on Azure.